**Q: I've triaged plenty of test failures where the report said little more than "failed". When a Qlane run fails, I gather that I get reproduction steps too. Correct?**

Correct. The Qlane connector, listed in the Claude marketplace, lets a user read what a test run found. Its listing says that each failed case comes with three things: what went wrong, the steps to repeat it, and its evidence.

So the report on a failed case goes beyond a pass or fail mark, and includes a way to reproduce the problem. These findings come from Qlane running the app and testing it in a real browser.